The **Compliance API**, **Analytics API**, and **Tenant usage keys** settings in Claude for Government don't revoke keys when they are turned off. A key that scripts use to read audit events or usage data remains unrevoked, and it works again once the setting is back on. To stop a key permanently, revoke it, which takes effect immediately and can't be undone.